MCP tunnels for Claude Enterprise are obtained through Anthropic's account team for your organization. The feature is available in that product, and asking the account team is how access is granted. A tunnel gives Claude a path to a private Model Context Protocol (MCP) server for members who work in claude.ai. Claude Platform differs: tunnels there are in research preview, and developers request access to that preview.